Late on a Friday, a museum archivist pastes the address of a hosted catalog-search service into a configuration file on her computer, restarts the app, and finds that none of its tools appear.

The file was `claude_desktop_config.json`, and that is the cause. According to the remote HTTP scaffold reference of the `build-mcp-server` skill in Anthropic's `mcp-server-dev` plugin, remote MCP servers configured in `claude_desktop_config.json` are ignored. A remote MCP server is one deployed at a URL, which users connect to without installing anything.

For both Claude Desktop and Claude.ai, the route is the settings screen: open Settings → Connectors → Add custom connector and add the server's URL. The archivist leaves the configuration file alone and adds the catalog service there instead.